The `/competitive-analysis` slash command, from the research-agent demo in Anthropic's GitHub repository anthropics/claude-agent-sdk-demos, states under "Output Format" what its report should be suitable for. It names three uses. One is an executive briefing, specified as a 1-page summary. Another is a detailed analysis containing the full findings. The third is a comparison matrix that sets the company or product against its competitors.